**The sequence of a Claude Code Action run**

Four stages follow one another in each run: prepare, CLI installation, execution and cleanup. Prepare handles auth, permissions, the trigger check, and the creation of the branch and comment. The Claude Code CLI is installed next. Execution calls `base-action/` functions, and these are imported directly, with no subprocess involved. During cleanup the tracking comment is updated and the step summary is written. One file coordinates all four stages, the single entrypoint `src/entrypoints/run.ts` of Claude Code Action in the anthropics/claude-code-action repository.